Discounts included, credits not yet taken off: that is the cost a Claude Enterprise finance team should bill back to each department, even though it might differ from the invoice. The list-price cost of the same usage is reported next to it. In the Usage and Cost Analytics API, whose reports by claude.ai project and project tag are in beta, the chargeback figure is the `amount` field of a cost row and the list-price figure is `list_amount`.